**Which Anthropic embedding model should I call for semantic search? I can't find one next to the Claude models.**

You can't find one because Anthropic does not offer its own embedding model. Embeddings, the numerical representations of text that let you measure semantic similarity, come from a separate provider. One option is Voyage AI by MongoDB, although it is worth assessing several vendors for your use case.

Voyage AI has three recommended general-purpose models. Pick `voyage-4-large` for the best quality, `voyage-4-lite` for the lowest latency and cost, and `voyage-4` for balanced performance. With the `voyageai` Python package and `VOYAGE_API_KEY` set, the choice is one argument:

```python
import voyageai

vo = voyageai.Client()
result = vo.embed(["Sample text 1"], model="voyage-4", input_type="document")
```